A tenant administrator is the person an organization owner asks when a Claude for Government organization needs to change how many seats it holds. There is one exception. If the organization manages its own billing account, a Primary Owner makes the change using **Seats** on the Billing page. That Billing option is separate from the Seats page where owners view the seat counts for each tier, which is read-only and cannot alter the number of seats.